**`client.beta.sessions.resources.list()` and `client.Beta.Sessions.Resources.List()`**

`client.beta.sessions.resources.list()` is the Python, TypeScript and Ruby method that lists the resources of a Claude Managed Agents (beta) session, such as its mounted GitHub repositories. `client.Beta.Sessions.Resources.List()` is the capitalized form used in Go and C#. Both correspond to `GET /v1/sessions/{session_id}/resources`. A Python call passes the session ID:

```python
listed = client.beta.sessions.resources.list(session.id)
```